**I'm writing my own HTTP client for a pipeline that starts a dream, reviews the resulting memory, then launches a session with it. Is it the same beta header all the way through?**

No, that pipeline touches three call types in Claude Managed Agents, and each has its own beta header:

| Call type | Beta header |
| --- | --- |
| Dream endpoints | `dreaming-2026-04-21` |
| Session calls | `managed-agents-2026-04-01` |
| Memory store calls | `agent-memory-2026-07-22` |

Starting the dream (a research-preview job that rebuilds a memory store from past transcripts) needs the dreaming header. Reviewing or deleting the output store is a memory store call. Creating the session that attaches the new store is a session call. The Claude SDK handles this mapping for you.